A team lead has to leave a language port untouched for a week and wonders whether pausing will lose work and how he approves each phase. The sign-off gates in the Claude Code Migration Kit's prompts settle both questions. A workflow runs its phase to completion, returns the evidence and exits, and his sign-off is the act of kicking off the next one.

Pausing costs nothing because every queue is defined by what exists on disk. In the kit's words, "stopping is free and resuming is a re-invocation, not a recovery." When a kit prompt says "use a workflow," it means running the phase as parallel subagents that complete and stop at the gate. In stock Claude Code, that is a Task/Agent fan-out.